Lena runs Docker on a 32 GiB machine and wants every Claude Code task walled off so that a runaway one can't take its neighbors down. Her organization uses a self-hosted environment, the public beta on Team and Enterprise plans that runs Claude Code cloud sessions on runners she deploys.

She should run one runner per container, at `--capacity 1` so it serves one session at a time, and set the container's memory limit to one session's memory. The setting depends on the platform:

- Kubernetes: `limits.memory`
- Docker: `--memory`
- Compose file: `mem_limit`

The limits added together must stay below the host's memory. When the host itself runs out, the kernel can kill processes anywhere on it. Eight containers at 4 GiB would equal her full 32 GiB, so she needs fewer than eight at that size.